Before she reports migration status to her director, an engineering manager wants to know where the figures on her developer's progress display come from. If an AI is estimating them, she would rather not repeat them in a meeting.

The display is the live progress pane of the code-modernization plugin for Claude Code (early access, built on function hooks), and no model guesses anything it shows. It reads from three places: the files the plugin's commands write under `analysis/<system>/`, the files they write under `modernized/<system>/`, and the legacy code itself. When a fact is not on disk, the pane shows it as missing instead of filling the gap. A missing item on the display therefore tells the manager that none of those files holds that fact.